**Timestamps, cookies and leftovers: what to avoid with an OAuth CSRF token**

Timestamps and sequential IDs are ruled out for the value that guards an OAuth flow against Cross-Site Request Forgery (CSRF); it has to be cryptographically random. A timestamp like this one can be predicted by an attacker:

```javascript
const state = Date.now().toString(); // Attacker can predict!
```

Client-side cookies are the wrong place to keep the value, which belongs in the server-side session. Leaving it there after verification is also wrong, since it is meant for one-time use. These three rules govern the `state` parameter in the OAuth best practices of the Zoom plugin, a partner-built plugin in Anthropic's knowledge-work-plugins GitHub repository.